# Troubleshooting: messages from `/skill-doctor` and the skill-creator install in Claude Code

`/skill-doctor` is the Claude Code command that reports each skill's context cost and usage. The skill-creator plugin runs evaluations of a skill inside a Claude Code conversation. These entries cover messages you may see from either.

### `Skill usage reports are not available on this connection.`

You ran `/skill-doctor` over Remote Control from a phone or browser. Go to the machine where the session is running and enter the command in its terminal. An interactive session opens the report in the `/plugin` manager's **Stats** tab, while non-interactive mode with `-p` prints it as text.

### `/skill-doctor` isn't available

The command requires Claude Code v2.1.252 or later. Sessions that skip feature-flag fetching don't have it either.

### `Marketplace "claude-plugins-official" not found`

The skill-creator install needs the official marketplace. Add it, then run the install again:

```text
/plugin marketplace add anthropics/claude-plugins-official
/plugin install skill-creator@claude-plugins-official
```

### `Plugin "<name>" not found in marketplace "claude-plugins-official"`

Your local copy of the marketplace catalog may be out of date. Refresh it before retrying:

```text
/plugin marketplace update claude-plugins-official
/plugin install skill-creator@claude-plugins-official
```

### `Run /reload-plugins to apply.`

When this line appears in the install summary, Claude Code performs the reload for you. One case needs action: if the reload warns that your next message would re-read the conversation, enter the following so that the plugin's skills become available in the current session:

```text
/reload-plugins --force
```